Owning the process, rather than the output, is the skill that educators develop when they apply Delegation, Description, Discernment, and Diligence together to a task with AI. Those four competencies form the 4D workflow in Claude Academy's AI Fluency for K-12 Educators course. The point about process appears among the key takeaways of the lesson called "Tying it all together."